Workspace coverage chosen when a telemetry destination was added isn't permanent. An admin who wants Claude API spans from more or fewer workspaces to reach an observability platform can revise it in the Claude Console. Open the settings page at `https://platform.claude.com/settings/opentelemetry`, make sure the **Workspace** filter reads **All**, and click the destination. The options to edit are in its **Workspaces** section, and the **Save** button applies the change.